A developer adds a slow inventory recount to a warehouse-supplies assistant, and she wants Claude to keep chatting while it runs. Her company's organization has HIPAA readiness enabled, and her first request comes back with a 400 error. She starts deleting pieces to find a version that gets through.

No such version exists. She is using async tools on the Messages API, which aren't available to an organization with HIPAA readiness enabled. Any one of three things in a request triggers the 400 error:

- the wait tool, `{ "type": "wait_20261101", "name": "wait" }`
- a running result, meaning a `tool_result` block with `status: "running"`
- a late result, meaning any later `tool_result` for a call that already has one

In that organization, the recount gets one ordinary result after it finishes, and Claude receives none of that turn's tool results until the slowest call returns.